Late in a hackathon, Amara realizes that she started a Claude Managed Agents session by mistake. She wants it removed straight from her terminal, without writing a program. Her API key is already in `$ANTHROPIC_API_KEY`, and she saves the stray session's ID in `$SESSION_ID`.

One curl command to the beta Delete Session endpoint of the Claude API does it:

```bash
curl https://api.anthropic.com/v1/sessions/$SESSION_ID \
    -X DELETE \
    -H 'anthropic-version: 2026-10-21' \
    -H 'anthropic-beta: managed-agents-2026-04-01' \
    -H "Authorization: Bearer $ANTHROPIC_API_KEY"
```

The `-X DELETE` flag sets the HTTP method, the session ID goes at the end of the URL, and the key travels as a bearer token in the `Authorization` header. The deletion is permanent. On success Amara receives a 200 response whose `type` is `"session_deleted"` and whose `session_id` matches the session she removed.